`growth-pulse` is a skill in Anthropic's Small Business plugin that requires HubSpot plus one revenue source for its connected path. Its optional connectors are Mailchimp, PayPal, Shopify, Square, Stripe and TikTok Ads, and with nothing connected it works from CSV exports. `content-strategy`, in the same plugin, requires QuickBooks or PayPal, can optionally use Shopify and Square, and falls back to a sales CSV. In both cases the requirement covers only the connected path, since the fallback is always available.